"MDM only" is a label on some configuration keys for Claude Desktop on third-party (3P) deployments. It means the key can be set only in an MDM (device management) profile or in the local configuration file, and that Claude Desktop ignores it in a bootstrap server's response. A stricter variant exists: where the key's description says "MDM profile only", the local configuration file can't set it either. `bootstrapUrl` and `trustBootstrapDelivery` are examples of keys with the "MDM only" label.